The head of legal operations at a mid-sized firm clones a set of ready-made legal agents on Monday and expects contract alerts in Slack by Tuesday. Nothing arrives, and he wonders whether something is broken.

Nothing is broken. The managed-agent templates in Anthropic's anthropics/claude-for-legal repository, which are deploy manifests for Claude Managed Agents, are described as "cookbooks, not products." They are starting points, and the repository states that they will not work out of the box without adaptation and are not supposed to. Before the alerts can flow, his team has to adapt a template to its own document management system, its contract repository, its Slack workspace, its notification routing and its review cadence. The Tuesday deadline needs to become a plan for that adaptation work.